**Why Claude Science sessions can rise while messages don't**

An administrator may see Claude Science's active member, session, and skill counts grow while the message count stays where it was. The explanation is which product feeds each number. Messages and the other counts outside those three cover the standalone Claude Science app alone, and that app has closed. Activity through the Claude Science plugin in Claude adds only to active members, sessions, and skills.